# Launch checklist: giving Claude access to a service through a Claude Tag Bundle

Work through this list when your systems add a credential, meaning a stored secret for an outside service, to a Claude Tag Bundle. The Claude Tag API is in beta (header `experimental-claude-tag-2026-10-21`) and is limited to Claude Enterprise organizations. These items come on top of the general Claude Tag API prerequisites.

**Access**
- [ ] `ANTHROPIC_API_KEY` holds an Enterprise Admin API key.
- [ ] The key has `write:claude_tag` for changes and `read:claude_tag` for reads.
- [ ] You know the Bundle's ID, which starts with `capp_`.
- [ ] The Bundle is attached to every Slack channel or workspace where Claude should use its credentials.

**Secret**
- [ ] The type matches what you hold: `bearer` for an API key or token sent in an HTTP header, `basic` for a username and password, `gcp_service_account_key` for a Google Cloud service account's key file, or `oauth2_jwt_bearer` for a private key used in the OAuth 2.0 JSON Web Token (JWT) bearer flow.
- [ ] The secret grants only the access Claude needs. Anyone who can work with Claude where the Bundle is attached can have Claude use it.

**Request**
- [ ] It carries `display_name`, `allowed_hosts` and an `auth` object with the secret. The C# and Go SDKs call that object `Auth`.
- [ ] You have decided on path prefixes. Without them, the credential covers every path. Claude can use it with every HTTP method.

**Test**
- [ ] You waited about a minute, then asked Claude to use the service in a channel where the Bundle is attached. The API never tries the secret against the service, so a successful create call doesn't show that the secret works.